**Does each MCP call fetch a fresh token under a workload authorization grant? I assumed so, which would make rule changes instant.**

That assumption is wrong. In self-hosted Claude Managed Agents, where grants are in beta, the server signs a short-lived JWT that identifies the agent and trades it at the authorization server for an OAuth access token. Your servers then reuse that session's token until it nears expiry, for an hour at most. While the token is being reused, the session can miss whatever changed at the authorization server. Revocation has the same gap, because an issued token can go on working until it expires even after it has been revoked.